A patient opens a text from a dentist's booking app and sees `**Appointment Reminder**` with literal asterisks, followed by lines that start with hyphens. The phone is showing formatting marks as ordinary characters. In a recorded Claude Academy example, this came from a Claude Platform prompt that asked for a reminder without mentioning that it would be texted, so Claude formatted the reply with bold headings and a list. Those asterisks and hyphens are Markdown syntax.